An accounting dashboard written by Samuel runs three slow exports at once through a Model Context Protocol (MCP) server. Status updates keep moving the wrong bar, because his client assigns each update to whichever export started most recently.

MCP specification 2026-07-28 provides the link he is ignoring. Each `notifications/progress` notification carries a `progressToken`, which is the progress token that was given in the initial request. Its job is to tie the notification to the request that is under way. Samuel should keep a map from each token to its export and look up the token on every incoming update:

```json
{
  "progressToken": "oivaizmir",
  "progress": 50
}
```

This update belongs to the export whose initial request gave the token `"oivaizmir"`. A server sending updates repeats the token from that request rather than creating a new one.